**`coworkEgressAllowedHosts`**

`coworkEgressAllowedHosts` is the earlier name of `allowedEgressHosts`, the egress allowlist in Claude Desktop on third-party (3P) that the Claude tab checks before Web Fetch, the built-in URL retrieval tool, sends a request. The earlier name is the one to use in two situations: on a Claude apps gateway, and in Claude Desktop versions before 19.28495.0. In a gateway's configuration, objects and `$packageManagers` must not appear under `coworkEgressAllowedHosts`, because the gateway then doesn't start.